**Can't I just keep the embeddings in my RAG vector database and drop the source text? It feels like duplication.**

Keep the text, or at least a reference to it, alongside each embedding. An embedding is a numeric representation of a chunk of text, and a search that returns nothing but those numbers isn't useful. What a retrieval-augmented generation (RAG) system needs back is the actual text the embedding was generated from.

Claude Academy's "Building with the Claude API" course handles this in Python by attaching the chunk when adding each vector to its `VectorIndex` store:

```python
store.add_vector(embedding, {"content": chunk})
```

Search results then expose the passage as `doc["content"]`.